The escalation question in Part 1 of the corporate-legal cold-start interview (Anthropic's anthropics/claude-for-legal repository) asks who a matter goes to when someone more senior needs to sign off. Its examples include a novel issue in diligence, a materiality threshold decision and a consent matter with director conflicts. The user may give a name, a role, or "I decide myself." The answer feeds the escalation routing of /diligence-issue-extraction, /material-contract-schedule, /written-consent and every other skill in the plugin.